Pairing Claude Tag connects the entire Slack workspace, not one channel, so a team that wants a small pilot has to narrow things down once it has launched. There are two routes. Normally the admin follows the "Respond in all channels" step, which corresponds to the Slack page's `Enable Claude Tag in Slack` switch. That route is unavailable when the switch's caption says "Off: Claude stops responding in channels." In that case the admin sets blocked channel patterns, which exclude Claude Tag from the specific channels they match.